Single sign-on is finally working at a museum, and its systems manager, Tomás, wants to decide how staff get added to the organization. He looks after both a Claude organization and a Claude Console organization and needs the right screen in each.

The setting lives in the User provisioning section. In Claude, he opens Organization settings > Organization and access at claude.ai/admin-settings/organization. In Console, the page is called Identity and access, at platform.claude.com/settings/identity.

User provisioning offers three modes. Invite only, the default, means members are added and removed by hand. Just-in-time (JIT) adds people assigned to the Anthropic app in the Identity Provider (IdP) when they first log in. SCIM directory sync adds or removes members as the directory changes, and it is not offered on Team plans. After picking JIT or SCIM, Tomás holds off on "Save changes" until every user is assigned in the IdP.